**Q: I'm writing an admin button that reconfigures an agent's MCP servers while it's busy. What order should the backend do things in?**

A Claude Managed Agents (beta) session has to be `idle` before its agent configuration can be updated, so for a `running` session the order is:

1. Send a `user.interrupt` event by itself.
2. Wait until the status becomes `idle`.
3. Send the update.

In Python, you can read the status like this:

```python
retrieved = client.beta.sessions.retrieve(session.id)
print(f"Status: {retrieved.status}")
```

Handle one failure case. An interrupt doesn't end a workflow run, so if a run is open, step 3 still returns a 400 error. Also warn the admin that with async tools, interrupting ends the work that the agent is waiting for.